**Support ticket: "My MCP tunnel still says Needs certificate"**

*Reported.* Marcus has research preview access to MCP tunnels on Claude Platform, the feature that lets Claude call a private MCP server. He is following the quickstart's local Docker Compose setup. He ran the OpenSSL commands, has several files in `data/`, and asks why the Claude Console still shows a **Needs certificate** badge beside his tunnel's name.

*What he had done correctly.* He opened `platform.claude.com/workspaces/default/resources/mcp-tunnels`, picked his workspace in the sidebar picker (every tunnel belongs to a single workspace), clicked **New tunnel** and typed a name. **Set up programmatic access** stayed off, which is right because the quickstart provisions credentials manually. He then copied the **Domain**, a value shaped like `abcd1234.tunnel.anthropic.com`, and the **Token**, shown by clicking the eye icon, from the tunnel's **Connection** section. Those became `TUNNEL_DOMAIN`, used in the server certificate and the proxy's `tunnel_domain` setting, and `TUNNEL_TOKEN`, handed to the `cloudflared` container.

*What was missing.* He never returned to the Console after generating the files. The badge goes away once he opens the tunnel detail page, clicks **Add certificate**, and either uploads the certificate authority (CA) certificate or pastes its contents.

*His follow-up: which file?* The answer is `data/ca.crt`. The proxy, one of the tunnel's two containers, terminates inner TLS with a certificate signed by a CA that Marcus controls. The Console receives that CA's certificate. The server certificate and its key are what the proxy config names, as `/data/tls.crt` and `/data/tls.key`.

*Resolution.* Marcus uploaded `data/ca.crt`, and the badge cleared.